**Why does my Managed Agents session go quiet whenever a tool is running?**

*I'm new to Claude Managed Agents. My agent calls a slow tool, and until that finishes it does nothing else. Can it multitask?*

It can, provided the session was created with async tools. That feature lets the agent carry on while its tool calls are still running: it can keep working, and it can answer the messages you send in the meantime. A session without async tools behaves the way you describe, with the agent doing nothing else until its tool calls have results. The deciding moment is creation. A Claude Managed Agents session has async tools only if it was created with them, so you need a new session that has them turned on.